**Q: Finance is asking how long our Priority Tier deal with Anthropic could possibly run. I assumed these were all month-to-month?**

One month is only the shortest option. A Priority Tier commitment, the reserved Claude API capacity that gets requests prioritized over other traffic, has a term of 1 month, 3 months, 6 months, or 12 months. Check your contract to see which of the four you hold and when it ends.

Tell finance that these lengths describe existing agreements only. Priority Tier capacity commitments can no longer be purchased, so your organization keeps access through its contract end date. If guaranteed capacity is still needed, the route is Anthropic's sales team at https://claude.com/contact-sales.